**Resuming an interrupted fan-out without repeating finished work**

Starting over after an interruption is costly when a Claude API run has spawned dozens of parallel subagents. Anthropic's orchestration-mode example, in Python, avoids this by recording each completed result on disk under the SHA-256 digest of the prompt that produced it. On a rerun, a prompt whose digest is already in the local JSON file gets the stored answer and no subagent is launched, so only subtasks that never completed execute again. This mechanism is the content-addressed journal, applied through the `journaled` function.

```python
# run_subagent executes only when the prompt has no recorded result
journaled(prompt, lambda: run_subagent(model, prompt))
```